Five blocks sit inside one `dashboard-container`: a header for title and filters, a KPI row, a chart row, a table area and a dated footer.

```html
<div class="dashboard-container">
    <header class="dashboard-header">
        <h1>Dashboard Title</h1>
        <div class="filters"></div>
    </header>
    <section class="kpi-row"></section>
    <section class="chart-row"></section>
    <section class="table-section"></section>
    <footer class="dashboard-footer">
        <span>Data as of: <span id="data-date"></span></span>
    </footer>
</div>
```

In the page head, `chart.js@4.5.1` and `chartjs-adapter-date-fns@3.0.0` load from cdn.jsdelivr.net, both with a sha384 `integrity` attribute and `crossorigin="anonymous"`. This skeleton is the base template of the `/build-dashboard` skill in Anthropic's Data Analyst plugin.